**My agent saved fine with `inference_geo` set, so validation is done and I can stop handling geo errors in the rest of my Managed Agents code, correct?**

Saving is only the first of three checkpoints. In Claude Managed Agents, `inference_geo` is the pin in the agent's `model` object that chooses the geography serving its model requests. The platform validates it against `allowed_inference_geos`, the workspace's allowlist of geographies, at each of these stages:

1. When the agent is saved.
2. When a session is created from the agent.
3. On every turn that the session serves.

A pin that passed at save time can therefore be rejected later if the allowlist narrows to exclude it. Keep error handling around session creation and around each turn, since a running session refuses further turns once its pin is no longer allowed.